Before recommending an AI course to the volunteers at her community library, Priya wants to tell them which outside service the add-on talks to, so that nobody is surprised by an unfamiliar address. For the AI School by MakeBox plugin in the Claude marketplace, the answer appears under "What's included" on its listing. The plugin comes with a connection named Makebox AI School, and that connection connects to school.makebox.ai. Priya can pass on both details exactly: the connection's name is written Makebox AI School, while the plugin itself is titled AI School by MakeBox. The plugin delivers the school as an MCP App, with a personal learning path and practical lessons on AI assistants, agents, Codex, coding agents, MCP and SaaS.